**A quoted `"true"` does not block preview scripts in the Claude desktop app**

If an administrator writes the string `"true"` or the number `1` to stop scripts in SSH and WSL HTML previews, the Claude desktop app disregards the value and logs a warning, because neither one is a Boolean. Only an unquoted JSON `true` turns the scripts off; anything else is ignored. The key that is this strict is `disableRemotePreviewScripts`, and its working entry in `managed-settings.json` is:

```json
{ "disableRemotePreviewScripts": true }
```